To deliver access rules for the Claude Office add-in through a per-user route, an admin does not write a different set of statements. The allow/deny array stays the same, and the thing to get right is its form: it is entered as native JSON, not wrapped into a string. A list denying response feedback, for instance, goes in as an actual array:

```json
[ { "effect": "deny", "action": "thumbs" } ]
```

This is how the claude-for-msft-365-install plugin says to supply `access_policies` when the admin uses per-user bootstrap, the hosted endpoint that the add-in is pointed at for dynamic config.